**Matter workspaces in the Employment Counsel Plugin**

The Employment Counsel Plugin (`employment-legal`) in Anthropic's claude-for-legal GitHub repository includes a skill called matter-workspace. A matter workspace holds the context of one client or engagement apart from every other, so that nothing from one engagement leaks into another. The skill describes itself as a thin file-management layer, and it is aimed at multi-client practitioners in private practice, whether solo, in a small firm or in a large firm.

Five subcommands make up its interface, summarized by the argument hint `<new | list | switch | close | none> [slug]`, where a slug is the short name of a matter. `new` creates a workspace, runs a short intake and writes `matter.md`. `list` shows matters with their status and an active flag. `switch` sets the active matter, `close` archives one, and `none` detaches from any active matter so that work proceeds at practice level only.

Each matter gets its own folder at `~/.claude/plugins/config/claude-for-legal/employment-legal/matters/<slug>/`:

```
<slug>/
├── matter.md
├── history.md
├── notes.md
└── outputs/
```

`matter.md` records the client, counterparty, matter type, key facts and overrides. `history.md` is a dated log of events, decisions, drafts and reviews. `notes.md` holds free-form working notes, and `outputs/` is an optional subfolder for skill outputs belonging to that matter.

Separate folders are paired with a reading rule. The skill instructs Claude never to read across matters unless `Cross-matter context` is `on` in the practice-level CLAUDE.md, the practice profile that sits above the `matters/` folder.